The `system` field on a Claude Managed Agents agent definition sets the top-level system prompt, and it stays fixed for the session's lifetime. The `system.message` event works alongside it: on a supported primary model, the event appends privileged system-level context to the session as a `role: "system"` turn. The prompt from the `system` field is not replaced and remains in place after the event is sent.